`offline_access` is what a customer has to approve, as part of `billing:attribution offline_access`, for your app to receive a refresh token in Claude Platform Linked billing (beta). The approval isn't enough alone: the **Offline access** setting must also be on for your app. When a customer approved earlier without `offline_access`, have them approve again. The new approval yields a refresh token and replaces their connection (the record tying their Claude organization to your user profile), and no unlink is required.